**Calls made by Claude's code can't be deferred**

Async tools let an application on the Claude Messages API answer a slow custom tool call with a running result and supply the outcome later. That option disappears when the call came from a program that Claude is running, as happens with programmatic tool calling. The first answer to such a call has to be the final one. Your dispatcher can tell where a call originated by inspecting the `tool_use` block: if its `caller` field names code execution, Claude's code made the call.